**Does an amount of "0" mean no cap in the Claude Enterprise Spend Limits API?**

*Other systems I've worked with use zero for unlimited, so I coded it that way.*

That reading is backwards here. The `amount` field is nullable, and the two values mean very different things in a member's effective row, which is the resolved limit returned by `GET /v1/organizations/spend_limits/effective`:

- `null` means unlimited: the member has no spend limit.
- `"0"` means the member cannot use Claude beyond the usage included in their plan.

A dashboard that labels `"0"` as unlimited would therefore mislabel members who are held to included usage. These meanings apply to effective rows. On a configured limit fetched by ID, `null` says only that no numeric limit is set.